`aws-external-anthropic:Get*` and `aws-external-anthropic:List*` match none of the Safety Cases actions on Claude Platform on AWS. Those actions, which authorize the API for reviewing messages flagged by automated safety monitoring, start with other verbs: `RevealAccountComplianceReviewCases`, `RevealAccountComplianceReviewNotices`, `RevealAccountComplianceReviewItem`, and `RespondToAccountComplianceReviewCase`. The mismatch holds in both kinds of IAM statement. In an `Allow`, the two wildcards grant no Safety Cases access, and in a `Deny`, they take none away.